**Q: Our firm just received a big discovery production in a contract case. Is Claude any use for something that size, or is it only good for summarizing one document at a time?**

Claude can work across a large legal discovery production, building a case chronology and identifying patterns among the documents. It synthesizes information from many documents together, and when that ability is paired with a lawyer's own expertise, it can surface patterns that might take days to identify by hand. In a vendor dispute, for example, that could mean noticing that milestones slipped repeatedly or that some scope changes never received a formal change order. The lawyer still has to check the result: cited document numbers, dates and quotes need verification before they go into briefs, filings or client communications.